Mariana runs a two-person shop that builds booking software for yoga studios, and she has noticed that her coding sessions with Claude Code go differently every time. Some days tests come first, other days they never get written. She wants a set of working habits she can add to Claude Code instead of explaining her process again in each session.

The Superpowers plugin, listed in the Claude marketplace, addresses this. Its listing presents it as a core skills library for Claude Code that covers test-driven development (TDD, writing tests before the code they check), debugging, collaboration patterns and proven techniques. The listing also calls it a comprehensive skills framework that teaches Claude structured software development methodologies. Mariana would install Superpowers from its marketplace page and then call its skills with slash commands such as `/brainstorming`.